**We've got an old federation issuer and a rule we no longer use. I figured I'd send a DELETE to each one's URL in the Claude API. Is that the way to retire them?**

Not with DELETE. In the Claude API's workload identity federation endpoints, issuers and rules are retired by archiving them, and archiving is a `POST` to an `/archive` path under the resource's ID:

```
POST /v1/organizations/federation_issuers/{federation_issuer_id}/archive
POST /v1/organizations/federation_rules/{federation_rule_id}/archive
```

The first call archives a federation issuer and the second archives a federation rule. For both, send an OAuth access token with the `org:admin` scope; Admin API keys are not accepted.